**Configuration and session state in a Workers-hosted MCP server**

An MCP (Model Context Protocol) server on Cloudflare Workers, as described by the `build-mcp-server` skill in Anthropic's mcp-server-dev plugin, rests on `McpAgent`. This is Cloudflare's wrapper, and it is responsible for three things: the streamable-HTTP transport, the routing of sessions, and the plumbing for Cloudflare's Durable Objects. Application code works only with `this.server`, which is the SDK's own `McpServer` class, so what the skill says in `tool-design.md` and `server-capabilities.md` holds without modification.

That division of labour explains the project's configuration file, `wrangler.jsonc`, which the template ships:

```jsonc
{
  "name": "my-mcp-server",
  "main": "src/index.ts",
  "compatibility_date": "2025-03-10",
  "compatibility_flags": ["nodejs_compat"],
  "migrations": [{ "new_sqlite_classes": ["MyMCP"], "tag": "v1" }],
  "durable_objects": {
    "bindings": [{ "class_name": "MyMCP", "name": "MCP_OBJECT" }]
  }
}
```

The `main` field points to `src/index.ts`. The compatibility date is `2025-03-10`, and the one compatibility flag is `nodejs_compat`. A single migration, tagged `v1`, lists `MyMCP` under `new_sqlite_classes`, and a binding named `MCP_OBJECT` refers to the class `MyMCP`, which is the server class that extends `McpAgent` in `src/index.ts`.

The skill calls the Durable Objects block boilerplate. It is present because `McpAgent` keeps session state in Durable Objects, and the developer does not interact with them directly.

One edit does reach into this file. The class name appears in it twice, so a developer who renames `MyMCP` has to change both `new_sqlite_classes` and `class_name` to the new name.